A legal operations specialist maintains her team's copy of Anthropic's claude-for-legal repository. She has just corrected one entry in a list of fast-changing privacy rules and wants to know two things: what else must she edit, and when does the list stop being trustworthy?

The list is the Privacy Currency Watch, `references/currency-watch.md` in the privacy-legal plugin, and it answers both. Whoever updates any entry also updates the last-verified date at the top, the line that read "Last verified: 2026-05-10." If that date is more than 90 days old, the file is to be treated as stale, and each entry must be verified before anyone relies on it. The file gives its reason: "A stale watch list is worse than no watch list — it looks current while being wrong."